A research lab's tooling maintainer wants a confirmation before anyone changes models mid-session in Claude Code, so that experiment notes stay comparable. She also wants to vet the shell commands that skills run while loading.

Two hook events fit. `PreModelSwitch` runs before a requested model switch and takes `permissionDecision` (allow, deny or ask) plus `permissionDecisionReason` in `hookSpecificOutput`:

```json
{
  "hookSpecificOutput": {
    "hookEventName": "PreModelSwitch",
    "permissionDecision": "ask",
    "permissionDecisionReason": "An experiment is in progress"
  }
}
```

A top-level `decision: "block"` cancels the switch too.

`PreSkillShellCommand` runs before a shell command in a loading skill. It accepts `permissionDecision` with `permissionDecisionReason`, or the top-level `decision`, but it can only block. She can use it to stop a command, not to approve one.